Every morning a script at a regional newspaper sets up an agent session to compile an events calendar. The developer who maintains it would like the job to be a single request: open the session and have the agent already working when the call returns, with no separate step to get it going.

The Claude Managed Agents API supports this directly. `sessions.create` accepts a parameter named `initial_events`, which seeds the new session, so the session begins working in the same call that creates it. The developer supplies the opening events through `initial_events` when creating the session.

Two conditions apply. Managed Agents is in beta, so the call carries the standard header `managed-agents-2026-04-01`, given in Python as `betas=["managed-agents-2026-04-01"]`. The Anthropic Python SDK must also be `anthropic>=0.118.0` for `initial_events` to be available on `sessions.create`.